A board game café keeps a small server running just so its rules chatbot can consult publishers' sites. The server builds search terms, downloads pages, strips the markup and hands the text to Claude, and it breaks often.

The Claude API offers two tools that replace this work. Web search lets Claude search the web, and web fetch lets it retrieve the content of a page. Both are server-side tools, which means that they run on Anthropic's infrastructure and the café's code executes nothing for them. Once the definitions are in the request's `tools` array, Claude handles the queries, the fetching and the processing of results.

```json
[
  { "type": "web_search_20260318", "name": "web_search" },
  { "type": "web_fetch_20260318", "name": "web_fetch" }
]
```

The developer can retire the downloader and the markup stripper.